**Q: If I give our labor and burden rates to Claude for Manufacturing during onboarding instead of setting environment variables, they're encrypted, aren't they?**

No. That path is the plugin's profile route, and `secret-config.md` states its trade-off openly: the rates are plain text in the plant's Claude memory. Anyone at the plant with access to that memory can read them. The `onboarding` skill says so before it asks for the numbers, so the person answering knows in advance.

The route exists for anyone who cannot set an environment variable, which includes every Cowork user. Where the plugin runs in Claude Code, environment variables remain the stricter option and take precedence.